**Identifier fields in the Get Cost Over Time response**

Four ID fields appear in the sample response of `GET /v1/organizations/analytics/cost_report`, the Claude API's legacy Claude Enterprise cost report:

- `organization_id`: `"org_013FP9SaFPBg7Kw7fetjn6cF"`
- `rbac_group_id`, the RBAC group (team): `"rbac_group_012rppKaSVsmTo6NqRDXQXNF"`
- `claude_tag_user_id`: `"U0123ABCDEF"`
- `slack_channel_id`: `"C0123ABCDEF"`

`claude_tag_user_id` holds a Slack user ID for Claude Tag (Claude in Slack) usage, not a claude.ai user ID. The last three are row fields populated only when grouped on. Requests need a `read:analytics` key, and new integrations should use `GET /v1/organizations/analytics/cost`.